The API, not the application, executes each catalog search and turns the results into usable definitions when Claude Platform's server-side tool search tool is in use. No more than 5 matches are returned by default, though Claude 4.5 and later models can adjust the count with a `limit` in the search input. Each match is a pointer that the API expands on its own into the complete tool definition; these pointers are `tool_reference` blocks.